**Python tools on machines provisioned with apt or Homebrew**

Tomás administers a fleet of Linux and Mac workstations and prefers to install everything through the operating system's package manager. A colleague's Agent Skill, a set of agent instructions in `SKILL.md`, needs to run two Python tools without bundling any code.

`uvx` has become the standard recommendation for one-off Python commands in a skill. `pipx` suits Tomás, though: it is a mature, reliable alternative that is more widely available from OS package managers.

```bash
apt install pipx
brew install pipx
```

Like `uvx`, `pipx` runs packages in isolated environments, and it does not come with Python, so that separate install is required. The commands in `SKILL.md` then read:

```bash
pipx run 'black==24.10.0' .
pipx run 'ruff==0.8.0' check .
```

The version follows `==` inside quotes, whereas `uvx` uses the form `uvx ruff@0.8.0 check .`.